The Allium connector for Claude, used to query and analyze blockchain data, lists three tools for documentation and schemas and three for SQL and results.

Documentation and schemas:
```
browse_docs
search_docs
search_schemas
```

SQL and results:
```
run_sql_query
get_query_run_results
get_terminal_results
```

All six are among the 24 tools named in Allium's Claude marketplace listing, which also says the connector can find the right table in Allium's schemas and docs.